**Q: I have an old text file that Claude Code refuses to change. The error mentions NUL bytes, and on another file it complains about "big-endian". I don't really understand encodings. Is there a way around this?**

There is: have Claude use a shell command. You have run into these two Claude Code messages:

- `File has NUL bytes in its first 8 KB`
- `File is UTF-16 big-endian (it starts FE FF), which these tools cannot write`

For either one, ask Claude to make the change with a shell command that keeps the file's encoding. Include that last condition in your request, for example: "Make this edit with a shell command, and keep the file's current encoding."